# Lab notebook: timing three calls from two scripts

**Setup.** A Claude Managed Agents session with async tools (beta, header `managed-agents-2026-04-01`) runs in a cloud environment. The agent starts two scripts, pieces of work that act through tool calls. Script A runs a test suite with `bash`. Script B runs a short `ls` and then calls an MCP tool.

**Observation 1: `ls` finished only after the tests did.** This is permitted. The thread's scripts share a shell, and the server can hold a `bash` call until the running one ends, whichever script made it.

**Observation 2: with the test command awaiting confirmation, `ls` ran first.** A call that waits for confirmation doesn't occupy the shell, so later calls can overtake it.

**Observation 3: the MCP call started late too.** The shell isn't the only cause of delay. The server can postpone a call while other calls run or wait on an answer from the developer. It can do the same while the agent responds, lists the thread's scripts, or ends one. Scripts can also be paused when the agent has a lot of unread output.

**Not reproduced: a rate limit.** If the organization's sessions hit one, the server retries the script's call later, and the whole thread is inactive until then.

**Time limits for comparison.**

| Call | Limit |
| --- | --- |
| `bash` | about 5 minutes |
| MCP tool | about 4 minutes, or about 5 if the MCP server keeps streaming its response |
| Other tools run by `EnvironmentWorker` or the session tool runner | 325 seconds in the latest SDK version |
| Custom tool answered by our code without either helper | none of its own |

A call that becomes an MCP Task is the exception whose time limit async tools change.

**Conclusion.** The order in which scripts issue calls doesn't predict when those calls run.